The ncr-writeup skill in Anthropic's Claude for Manufacturing plugin gives Claude a rule about document revisions when citing a requirement in a nonconformance report: "Cite the requirement at the revision the part was actually built to", not the current one. If two revisions disagree, the skill directs Claude to record both of them and state which one the part was made against. Silently choosing the newer revision is ruled out.